A compliance manager at a software firm already tracks controls for SOC 2 and ISO 27001 reporting. Her security lead forwards a list of new advice on AI-driven attacks, and she fears it means building a second, unrelated program.

The list is Anthropic's post "Preparing your security program for AI-accelerated offense," and it addresses her concern directly. Anthropic says that for organizations reporting against SOC 2 and ISO 27001, the recommendations map directly onto controls they are already tracking. It also acknowledges that many of the recommendations are already part of the existing security consensus.

What Anthropic adds is an ordering. It prioritized the advice according to which controls it has seen hold and which it has seen degrade. The manager can therefore match the recommendations to her existing controls and use Anthropic's priorities to decide which deserve attention first.